`UIStateTemplate` is the TypeScript type of the `config` that each UI state file exports in the email-agent demo's UI State and Components Specification (anthropics/claude-agent-sdk-demos repository). The file imports it from `'../types'` and defines an interface for its state, here `FinancialDashboardState`. The config carries `id`, `name`, `description` and `initialState`, the state used on creation.

```typescript
import { UIStateTemplate } from '../types';

export const config: UIStateTemplate<FinancialDashboardState> = {
  id: "financial_dashboard",
  name: "Financial Dashboard",
  description: "Tracks income, expenses, and financial metrics",
  initialState: {
    expenses: [],
    income: [],
    categories: {},
    monthlyTotals: {}
  }
};
```